**The confirmation dialog for workspace data retention**

The confirmation dialog on the Claude Console Data retention page opens after **Standard data retention** (30-day retention) is selected for a workspace and **Save** is clicked. It presents the terms that apply to data retention for that workspace, and retention turns on only once they are reviewed and accepted. To verify, reload the page and check that **Standard data retention** is selected. Requests from that workspace to Covered Models, the models such as Claude Opus 5.6 that require 30-day retention, then succeed.